**Where does the workspace ID go when managing workspaces on Claude Platform on AWS?**

A script that archives a workspace on Claude Platform on AWS puts the `wrkspc_` ID in the URL path, and so does one that fetches or updates a workspace. A script that lists workspaces or creates a new one acts at the organization level. In both cases the `anthropic-workspace-id` header, which inference and resource calls use to name their target, can be left out. The calls that behave this way are the Admin API workspace endpoints.